**Q: What's the difference between "Claude Mythos 5.2" and "Claude Mythos Preview" in Microsoft Foundry? I can't tell whether either is open to us.**

They come with different access terms. Claude Mythos 5.2 (`claude-mythos-5-2`), together with Mythos 5.1 (`claude-mythos-5-1`) and Mythos 5 (`claude-mythos-5`), has limited availability on Microsoft Foundry. All three are hosted on Anthropic only, with no option to run them hosted on Azure.

Claude Mythos Preview is a research preview, and on Foundry it is available to invited customers. Without an invitation, leave it out of your plans.

If you do have access to a Claude Mythos model, authenticate with Microsoft Entra ID tokens, which is the method to use for those models on Foundry.